**To save a message, I concatenate my harness's status reminder with whatever the user typed mid-task. Fine for Claude Sonnet 5.5?**

No, split them. A harness notice and the user's words should never share a block. Claude Sonnet 5.5 sometimes treats a genuine mid-task user message as a possible prompt injection, and keeping the two apart helps avoid that misread.

The user's words belong in the user message that carries the `tool_result` blocks, as a text block after the last `tool_result`. The harness notice, such as a reminder to give a progress update, goes in a separate mid-conversation system message placed after the user's words.